YMCA South Australia, a nonprofit that uses Claude, runs a network made up of 16 recreation contracts, around 50 after-school care and early learning sites, and specialist programs. The recreation contracts cover aquatic centers, fitness facilities and gymnastics centers. Geographically the network reaches from metro Adelaide to regional centers like Port Lincoln and Whyalla. Marketing, technology, finance, risk, and people and culture for all of it are handled by a small corporate services team.